**`BetaManagedAgentsSpanModelUsage` (Claude Managed Agents, beta)**

`BetaManagedAgentsSpanModelUsage` is the token usage object in the Claude API's Managed Agents beta. It reports `input_tokens` (input consumed), `output_tokens` (output generated), `cache_creation_input_tokens` (tokens used to create prompt cache), and `cache_read_input_tokens` (tokens read from prompt cache). An optional `speed` field, `standard` or `fast`, gives the inference speed tier the request actually ran at. `speed` mirrors `usage.speed` on `/v1/messages` and is present only when the fast-mode beta is active.